One line was added for a new warranty lookup tool, and the three older tools at an appliance repair company went silent. All three run beside the tunnel in the same Kubernetes namespace, and none of their settings were touched.

The company runs an MCP tunnel for Claude Enterprise from the Helm chart, with the chart's egress policy on. The developer listed the new Model Context Protocol (MCP) server in the top-level value `networkPolicy.egress.mcpServers`, which had been empty. A default rule had allowed all pods in the release's namespace, and the first entry in that list ends it.

Whenever you add a server to an empty list, add your other MCP servers too. Put all four in `values.yaml` and apply the change. A server missing from the list is one thing to check when the proxy logs `upstream connection failed` or `DNS lookup failed`.